**Q: Why do MCP maintainers want to rework transports again? I thought the July 2026 release sorted that out.**

The 2026-07-28 release of the Model Context Protocol (MCP) made a remote MCP server a normal HTTP workload, and MCP increasingly relies on HTTP specifics such as headers and status codes to carry transport-level information. The roadmap updated 2026-11-16 names three resulting costs. Every HTTP-native feature either needs a second design specific to stdio, the stdin/stdout transport for local servers, or doesn't work locally. SDKs maintain two transport pipelines. Protocol metadata is also duplicated across HTTP headers and message fields, which servers have to cross-validate. The maintainers want to move to one transport model with standard HTTP practice on top of it.